Up to 10 connectors can go to Anthropic in one request to enable the **Continue with Claude** dialog box (beta), provided their servers use the OAuth app's client ID. The request succeeds only from the organization's default workspace in the Claude Console. You pick the connectors in a dialog box titled **Submit connectors for review**, reached from the app's **Settings** tab by clicking **Submit for review** under **Connectors**, and confirm with a button of that same name.